Every year Hannah, a dental hygienist, draws a blank on her brother-in-law. They meet rarely, she barely knows him, and she can't even write a useful description to ask for ideas with. In this situation she can reverse the roles and have Claude ask the questions. A prompt like this does it: "I'm completely stuck on my brother-in-law. I don't know him that well and I never know what to get him. Can you interview me about him? Ask me questions that might help surface a good gift idea." Hannah then answers what Claude asks. The approach can work because being questioned prompts her to think about him differently, and sometimes the right gift surfaces that way. No extensions or other setup are required for this kind of gift brainstorming with Claude.